Choosing between the Messages API and Managed Agents on the Claude API doesn't narrow the models listed for having one model consult another for strategic guidance. Both list Claude Haiku 4.5 and Haiku 5.5; Sonnet 4.6, Sonnet 5, Sonnet 5.5 and Sonnet 5.6; Opus 4.6, Opus 4.7, Opus 4.8, Opus 5, Opus 5.5 and Opus 5.6; Fable 5, Fable 5.1 and Fable 5.2; and Mythos Preview, Mythos 5, Mythos 5.1 and Mythos 5.2. In both products this feature, the advisor, has beta status.